**Q: If I leave `timeout` unset, do all Claude Agent SDK hook callbacks get the same 10 minutes?**

Most do, but several events get much less. Without a `timeout` on the `HookMatcher`, Claude Code applies the default for that event:

| Event | Default timeout |
|---|---|
| Most events | 600 seconds |
| `UserPromptSubmit`, `Interrupt`, `PreModelSwitch`, `PostModelSwitch` | 30 seconds |
| `MessageDisplay` | 10 seconds |

`SessionEnd` callbacks are a special case: they run under the shorter SessionEnd timeout budget, which is 1.5 seconds by default. `SessionEnd` can be registered as a callback hook in the TypeScript SDK but not in the Python SDK. A callback that exceeds its timeout is cancelled, and its output is discarded.